**Decision guide: when JetBrains reaches for Claude Fable 5**

This guide follows the reasoning that Vladislav Tankov, CTO at JetBrains, gave in an interview Anthropic published on August 13, 2026. It reflects one company's practice at that date.

**Does the job mainly need to get done reliably?** Tankov said Opus, for which he named no version in this remark, is seen as a workhorse that can be counted on to do the work.

**Is the developer unsure how to approach the problem?** That is the case for Claude Fable 5, which JetBrains uses when it really needs good reasoning and something close to a partner. A JetBrains tech lead used it on a rich text editor component that the company had tried a few times over the years, and Tankov said the model almost one-shotted it.

**Is the work complicated and long-running?** Look at cost per task as well as token price. JetBrains keeps leaderboards for quality, cost per task and speed, and Tankov said that Claude Fable 5, though more expensive per token, is cheaper per task in some cases, particularly work of this kind.

**Is it an experiment in building or porting a whole application?** JetBrains gives an agent running Claude Fable 5 specifications in text and images and has it implement sophisticated IDE-like apps. The agent can also write specifications from an existing app, so the two steps together move an app to another runtime, framework or language in a nearly black-box setup.

**Is it security work?** Tankov counted this among JetBrains's biggest uses of Claude Fable 5. The company runs white-box testing on its own products to find vulnerabilities, and he said the model supports the work rather than blocking it. Because JetBrains serves large enterprises in regulated industries, its security team is preparing for outsiders to probe its products with Claude Fable 5 or similar-class models.